**Q: After installing srt with loopback open on Windows, I noticed a new proxy-related environment variable inside the sandbox. What's it for, and are my localhost requests still filtered?**

With loopback open (`network.allowLocalBinding` on, installed with `--allow-loopback`), Anthropic Sandbox Runtime (srt) on Windows (alpha) sets this variable:

```
no_proxy=localhost,127.0.0.1,::1
```

It is set in lower case only, like the other proxy variables. Its purpose is to make proxy-aware clients connect to local servers directly. Those requests bypass the filtering proxy, so they are not filtered there. With loopback closed, the sandbox sets no `no_proxy`, and `localhost` requests go to the proxy, where the domain allowlist decides them.